# Troubleshooting: a Claude Code hook looks at the wrong directory after Claude enters a worktree

**Symptom.** This Claude Code hook runs a style checker from the project's `.claude/hooks/` directory after any Write or Edit tool call:

```json
{
  "hooks": {
    "PostToolUse": [
      {
        "matcher": "Write|Edit",
        "hooks": [
          {
            "type": "command",
            "command": "${CLAUDE_PROJECT_DIR}/.claude/hooks/check-style.sh",
            "args": []
          }
        ]
      }
    ]
  }
}
```

Partway through the session, Claude enters a worktree. You changed the worktree's copy of `check-style.sh`, but the hook keeps running the copy in the original directory.

**Cause.** `${CLAUDE_PROJECT_DIR}` names the directory the session started in. Entering a worktree mid-session doesn't move it, so `${CLAUDE_PROJECT_DIR}/.claude/hooks/check-style.sh` resolves to the same file as before.

**Fix.** When the script needs Claude's current location, read the `cwd` field from the hook's input JSON, which a command hook receives on stdin. That field tracks Claude: it holds the worktree root once Claude has entered a worktree, and it holds the new directory after Claude runs `cd`.

**Cases that look similar.**

- If you launch Claude Code with the `--worktree` flag, the worktree is the starting directory, and `${CLAUDE_PROJECT_DIR}` points at it.
- If you run `/cd` on v2.1.345 or later, command hooks defined only in the new directory's settings get that directory as `${CLAUDE_PROJECT_DIR}`.
- A worktree session started from the desktop app is a separate case, so check where `${CLAUDE_PROJECT_DIR}` points there before relying on the behavior described here.